A game studio already exports its Claude Tag transcripts every night, and a developer proposes dropping the separate job that archives Slack channels. Both jobs seem to store the same conversations, and the team wants every post available for project retrospectives.

The Slack archive has to stay. Claude Tag transcripts, which Claude Enterprise organizations fetch through the remote session endpoints of the Compliance API, are records of Claude's sessions, and Claude doesn't receive every Slack post. Read end to end, they will not add up to a full record of a channel.

The two exports answer different questions. The Compliance API transcript shows prompts, assistant responses, and tool calls and results in a session, while the studio's own Slack history is what to keep when every post is needed.